A developer at a hotel chain is writing an internal tool that manages the secrets Claude uses to reach booking systems. Her error handler treats every failure as bad input, yet some responses arrive with other statuses.

The tool changes the credentials of a Bundle, the object that holds Claude's repositories, plugins, credentials and domain entries, through the Claude Tag API. This beta is for Claude Enterprise organizations only. Its credential errors have status `400`, with three exceptions:

| Code | Status |
|---|---|
| `credential_already_exists` | `409` |
| `credential_host_in_use` | `409` |
| `create_outcome_unknown` | `503` |

Because one status can have several causes, the handler should read `error.details.error_code` when the response holds it, and go by the status when it doesn't. The two `409` codes report a clash with another credential in the Bundle. The `503` code means that the API couldn't confirm that it added the credential.